**`PermissionDeniedError` covers every `403`**

`PermissionDeniedError` is the Anthropic SDK class for all `403` responses, and `PaymentRequiredError` plays that role for `402`. In linked billing (Claude Platform OAuth, beta), catching one of them tells you the status only. Read `error_code` on the error, spelled `errorCode` in TypeScript, to learn which refusal occurred. This one-class-per-status pattern holds outside Go, though some languages name the classes differently. One code, `linked_organization_billing_unavailable`, can also arrive inside a streamed reply.